Wiz's Go PDF library, migrated from the Python library pypdf with Claude Code, first went to production with a feature flag. According to Anthropic's customer story about the cloud security company, 99% of its results matched those of the original. The remaining 1% required debugging against real customer data, and that sensitive data had to remain on-premises. Engineer Liron Levin, who ran the deployment, therefore needed a debugging method that kept the data away from Claude.